A platform administrator named Noor has inherited an agent whose configuration approves some actions, forbids others, and also sets an overall level of supervision. She wonders whether these three things are judged separately or as one decision.

In the Claude Agent SDK, for both Python and TypeScript, they are evaluated together. The SDK takes the active permission mode, which expresses how much human oversight is wanted, along with the allow and deny rules, and evaluates them in a fixed order.

For Noor, this means the mode and the rules need to be reviewed as a group. The mode lives in `permission_mode` (Python) or `permissionMode` (TypeScript), with `acceptEdits` as one value that auto-approves file edits. The allowed tools list is not the full picture either, because tools missing from `allowedTools` can still be called, subject to the permission mode.